Compaction at a token threshold is switched on differently in the two Claude Platform products that offer it, both in beta. The Messages API summarizes older context only when a request opts in by placing a `compact_20260112` edit in `context_management.edits` and sending the `compact-2026-01-12` beta header. Claude Managed Agents has compaction always on and shrinks the session's conversation history to fit the context window. A Messages API opt-in with the Python SDK looks like this:

```python
response = client.beta.messages.create(
    betas=["compact-2026-01-12"],
    model="claude-opus-5-6",
    max_tokens=16000,
    messages=messages,
    context_management={"edits": [{"type": "compact_20260112"}]},
)
```